**`external_key.id` in the Python SDK**

`external_key.id` is the external key ID that the Claude Platform Admin API returns when a customer-managed encryption key (CMEK) is added with `client.organization.external_keys.create()`. It has the form `ekey_<id>`, and both later steps, validating the key and attaching it to a workspace, ask for it. The response that carries it looks like this:

```json
{
  "type": "external_key",
  "id": "ekey_<id>",
  "display_name": "<friendly-name>"
}
```